**Q: How do I redirect an agent that's heading the wrong way in Claude Managed Agents (beta)? I interrupted it and it simply went quiet.**

Going quiet is the expected result. A `user.interrupt` event makes the agent stop mid-task, but the agent doesn't see the interrupt as a message. It just halts. Redirecting therefore takes two steps. Send the `user.interrupt` to stop the current work, then send a follow-up `user` event, such as a `user.message`, that explains what to do instead, for example "Skip the refactor and only fix the failing test." An interrupt sent while the session is paused at its budget is the exception: it is accepted and ignored.